About 1 paused turn in 30 is where a longer cache lifetime begins to pay for itself on Claude Opus 5.5 and Claude Sonnet 5.5, as worked out from token counts. Anthropic's working rule for any model leaves room above that figure. When a conversation depends on a human reply and at least about 1 gap in 20 lasts from 5 minutes to an hour, with few going beyond an hour, choose the 1-hour prompt cache duration, unless a rule naming the model in use says otherwise.